**Surely the visitor methods I skip are harmless no-ops? I'm writing a `JsonValue.Visitor` with the Anthropic Java SDK and only care about booleans.**

They aren't no-ops. `JsonValue.Visitor`, the object you pass to `accept` on a `JsonValue` to branch on its JSON type, sends every unimplemented method to `visitDefault`, and `visitDefault` throws by default. With only `visitBoolean` overridden, an array or object value ends in an exception.

Besides `visitNull`, `visitBoolean` and `visitNumber`, the visitor's methods include `visitMissing`, `visitString`, `visitArray` and `visitObject`. Implement the ones for the types you expect to meet. For a single catch-all, override `visitDefault` itself, and all the methods you skipped will delegate to your version.